The request body of the Claude API's `POST /v1/messages/count_tokens` endpoint can hold `messages`, `model`, `system`, `thinking` and `tools` in the same call. In this body for `claude-opus-5-5`, `system` is an array of text blocks, `thinking` has the type `adaptive`, and the tool has a `name` and an `input_schema`:

```json
{
  "messages": [{"content": "Hello, world", "role": "user"}],
  "model": "claude-opus-5-5",
  "system": [{"type": "text", "text": "Today's date is 2024-06-01."}],
  "thinking": {"type": "adaptive"},
  "tools": [
    {
      "name": "name",
      "input_schema": {
        "type": "object",
        "properties": {"location": {"type": "string"}},
        "required": ["location"]
      }
    }
  ]
}
```